A developer at a robotics manufacturer wants Claude in the firmware team's Slack channel to reach one more repository. His request to add it to the Bundle fails with `400`, and a later attempt to store a credential fails with:

```text
this API stores no {credential or domain} for an organization that uses customer-managed encryption keys
```

The braces mark the part that varies. Both failures carry the Claude Tag API code `cmek_operation_unsupported`. The API is in beta and available only to Claude Enterprise organizations.

The code means the organization uses customer-managed encryption keys (CMEK). Through this API, such an organization can't add repositories or plugins, and it can't add or update credentials or domain entries. The refusal comes from the organization's setup, so editing the repository name won't help. He should ask the Anthropic account team what his organization can change.